**Should our help article list ZDR among things the enrollment link offers?**

*Documenting what end customers can do after opening the Verification Portal link from our Claude-based product. Can I include "apply for zero data retention"?*

Include it only if Anthropic has told you that your end customers apply for zero data retention (ZDR) from that link. Without that word from Anthropic, don't present the enrollment link as a route to ZDR.

If it does apply to your platform, describe ZDR separately from other Anthropic programs, since it has its own conditions and its own status field. Before giving ZDR to an end customer who applied for it, check that their data retention exemption is `active`.